**The sequence of a session stop on a self-hosted worker**

In Claude Managed Agents (beta), a session in a self-hosted environment is handled by a worker that holds a work item for it. Stopping is a request to that worker: `POST /v1/environments/{environment_id}/work/{work_id}/stop` asks it to shut the session down. The method is `client.beta.environments.work.stop()` in Python, TypeScript and Ruby, `client.Beta.Environments.Work.Stop()` in Go and C#, `client.beta().environments().work().stop()` in Java and Rust, and `$client->beta->environments->work->stop()` in PHP.

The default sequence has four steps:

1. The work item changes to `stopping`.
2. The worker detects the change on its next lease heartbeat.
3. It cancels the session's in-flight tool calls and confirms the shutdown.
4. The work item changes to `stopped`.

Step 3 has an exception for Python SDK workers. A synchronous custom tool, meaning one defined with `@beta_tool`, can't be canceled by the worker. The worker first gives such calls up to 150 seconds to finish, counted in total. After that, any tool that is unfinished is left running, and the worker posts an error result for its call.

Sending `force: true` changes the bookkeeping. The item is marked `stopped` at once, with no wait for the worker's confirmation. Step 2 doesn't move, however: the worker still learns of the stop on its next heartbeat, so an in-flight tool call ends no earlier than it would have.

The option is written `force=True` in Python, `Force = true` in C#, `.force(true)` in Java and Rust, and `--force` in the CLI. Go uses `BetaSelfHostedWorkStopRequest: anthropic.BetaSelfHostedWorkStopRequestParam{Force: anthropic.Bool(true)}`.